**Getting a document from an MCP server to Claude**

So my Model Context Protocol (MCP) server exposes some documents as resources, and I can read them fine. What are my options for using them with Claude in TypeScript?

**Answer:** The Anthropic TypeScript SDK has two beta helpers for a resource read with `mcpClient.readResource({ uri })`. `mcpResourceToContent` puts it in a message's `content` array, and `mcpResourceToFile` readies it for a file upload:

```typescript
import { mcpResourceToContent, mcpResourceToFile } from "@anthropic-ai/sdk/helpers/beta/mcp";

const anthropic = new Anthropic();

// mcpClient is an already connected MCP Client
const resource = await mcpClient.readResource({ uri: "file:///path/to/doc.txt" });
await anthropic.beta.messages.create({
  model: "claude-opus-5-6",
  max_tokens: 1024,
  messages: [
    {
      role: "user",
      content: [
        mcpResourceToContent(resource),
        { type: "text", text: "Summarize this document" }
      ]
    }
  ]
});

const fileResource = await mcpClient.readResource({ uri: "file:///path/to/data.json" });
await anthropic.files.upload({ file: mcpResourceToFile(fileResource) });
```